**Auto mode in Claude Code 2.1.271: what gets reviewed, and when**

Claude Code is Anthropic's agentic coding tool for the terminal and IDE. Its auto mode uses a safety classifier to review actions. Release 2.1.271 changed where that review applies in three places, and it also put a time limit on watches made with the Monitor tool.

*Network access per command.* The Bash, PowerShell and Monitor tools gained a per-command `allowed_domains` value, which applies in auto mode with sandboxing. The hosts that a command needs are reviewed together with the command. They are then opened for that one command, and any other host is refused.

*Inline shell commands.* A skill or a slash command can contain shell commands marked inline with `!`. From 2.1.271, auto mode handles these under default-mode permission rules instead of sending them to the classifier. Where no rule decides the command, it runs as a reviewed tool call.

*Subagent results.* A subagent is an agent that does work for a caller and reports back. Previously, auto mode reviewed the subagent's last message after the fact. The release replaced that with a dedicated hand-back call: the subagent reports through it, and the safety classifier reviews that call.

*Monitor deadlines.* Monitor is one of the three tools that received `allowed_domains`, and its watches changed as well. Every watch now has a deadline of at most 30 minutes, or 10 minutes in single-prompt `-p` runs, and it notifies Claude to re-arm. This replaced the `persistent` option, which had no timeout.